**Seeing how full a Claude conversation is in VS Code**

A conversation in the Claude Code VS Code extension makes room for itself by compacting automatically when space is needed, and you can trigger that earlier by entering `/compact` in the prompt box. To judge how much of the context window is taken, look at the prompt box as well. With default behavior, nothing is shown until usage passes the halfway point; from then on, the context indicator reports it.